A media archivist submitted a large batch to Zoom Scribe by mistake. She wants to see where that job stands and, if necessary, stop it. The Zoom AI Services API handles both through one path that carries the job's identifier in the `{jobId}` placeholder.

As listed in the AI Services reference of the Zoom plugin, a partner-built Claude plugin in Anthropic's knowledge-work-plugins repository, `GET /aiservices/scribe/jobs/{jobId}` gets the batch job's status and has the operation ID `getBatchJobStatus`. `DELETE` on the identical path cancels the batch job, and its operation ID is `cancelBatchJob`. She substitutes her job's ID, checks first, then cancels:

```
GET    https://api.zoom.us/v2/aiservices/scribe/jobs/{jobId}
DELETE https://api.zoom.us/v2/aiservices/scribe/jobs/{jobId}
```